A developer reviewing a rental application has two things open: a picture of page one and a list of numbers describing where each input box sits. A box near the top of the picture has a large vertical number, which looks backwards to him.

The numbers came from `extract_form_field_info.py`, a script in the pdf skill of Anthropic's anthropics/skills repository that lists a PDF's fillable fields as JSON. Each field's bounding box, `rect`, is described this way:

```
"rect": ([left, bottom, right, top] bounding box in PDF coordinates, y=0 is the bottom of the page)
```

Since y=0 is the bottom edge, a box high on the page has large `bottom` and `top` values. The skill's FORMS.md file has Claude analyze PNG images of the pages to determine each field's purpose, and it tells Claude to make sure to convert these PDF coordinates to image coordinates when doing so.